**If I cap waits at ten minutes, does a stuck async job get dropped from the conversation after ten minutes?**

No. With async tools on the Claude API, the time limit (the smaller of `timeout_seconds` and `max_wait_seconds`) covers a single wait. Once you answer that wait call, the async call is still running, and Claude can call `wait` again. To give up on a call that never finishes, your application has to end that call.

The length of a wait also matters for prompt caching. A wait that outlasts the cache's lifetime loses the cache, so take that into account when you choose how long your application leaves a wait call unanswered.